Parsing a request takes less information than carrying it out. In an invented example about drafting an email to todd about the PSR, the working-memory file CLAUDE.md is enough to identify Todd Martinez and the Pipeline Status Report. His communication preferences, that he prefers Slack and is direct, come from his profile, `memory/people/todd-martinez.md`. Loading CLAUDE.md for any request and opening `memory/` when execution needs full context is called progressive disclosure in the memory-management skill of Anthropic's productivity plugin, part of the anthropics/knowledge-work-plugins repository.